Ahmed Robinson coaches a team of inside sales reps. Half of them record their calls with Gong, and a few newer hires prefer Fathom. He would like those transcripts available when the reps use Anthropic's sales plugin from the knowledge-work-plugins repository.

Call recorders belong to the plugin's conversation intelligence category, written `~~conversation intelligence` in the placeholder naming shared across plugins. Four servers are included for it: Gong, Fireflies, Zoom and Otter.ai. Granola, Fathom and Chorus are listed as other options.

Gong is therefore one of the included servers, and Fathom is not. The Fathom users are still covered, because the sales skills speak of "call transcripts" as a category, and any connector in that category works. Ahmed's newer hires can connect a server for Fathom, or simply upload a transcript when nothing is connected.